An alerts service for academics sorts hundreds of calls for papers by how many days remain to submit. Its agent has no shell tool, and the helpers that read each call have nothing to measure the deadlines against.

In a dynamic workflow run on Claude Managed Agents (beta), where the agent writes a workflow that spreads items over other agents, those agents don't know the date or time. One system-prompt line asks the workflow to supply it:

```text
Take the current time inside the workflow and give the date and time to every agent.
```

The `bash` tool isn't needed, because today the workflow itself can read the clock. Two cautions apply. The time is in UTC, which matters when a deadline is stated in a local time zone. The API also doesn't promise that the workflow can read the clock, so this is current behavior only.